**Getting the shape of a hook right**

Ingrid, a DevOps engineer, wants Claude Code to run her script at a set moment. She first wrote a flat list of script paths in her settings, which isn't the structure the `hooks` setting takes.

`hooks` is an object keyed by hook event, the lifecycle point at which something runs. Each event's value is an array of `{ "matcher", "hooks" }` groups. Every entry in a group's inner `hooks` array has a `type`, which is one of `"command"`, `"prompt"`, `"agent"`, `"http"`, or `"mcp_tool"`. A script calls for `"command"`:

```json
{
  "hooks": {
    "PreToolUse": [
      {
        "matcher": "Bash",
        "hooks": [
          { "type": "command", "command": "~/.claude/hooks/check-bash.sh" }
        ]
      }
    ]
  }
}
```

Here `PreToolUse` is the event key, the array holds a single group matching `Bash`, and that group contains one command entry.